File descriptors 4 and 5 are reserved for the child Claude Code process by self-hosted runners on Claude Code v2.1.309 or later. A wrapper script, the executable the runner starts in place of the Claude Code binary, must not close or reuse either one. If a wrapper already uses 4 or 5, for example to save stdin, that use should move to a descriptor from 6 to 9. Earlier versions leave that range free too. Self-hosted environments are in public beta on Team and Enterprise plans.